`budget_tokens` is the field that fixes how much thinking a Claude Platform request asks for under extended thinking, the deprecated thinking type `"enabled"`. Its value also matters to prompt caching. Once the number differs from the one sent in the previous request, whether higher or lower, cached messages miss. The effect can reach further than messages, because cached tools and cached system prompts can miss after the same change. A miss on messages is the certain result, and a miss on tools or system prompts is a possible one.